Sarah Novotny is the Interim Lead of the Model Context Protocol (MCP) Governance Working Group. The group's charter gives her affiliation as Independent (contract Anthropic) and her GitHub handle as @sarahnovotny. Her interim term may last no more than one year, counted from the charter approval date entered in the charter's Changelog. David Soria Parra, known on GitHub as @dsp-ant, is the group's sponsor.